Imagine a gateway whose base OTLP address is `https://gateway.example.com/otlp` but which accepts traces at `https://gateway.example.com/custom/traces`. Appending `/v1/traces` to the base would point the Claude API at the wrong path. Because both URLs share a host, which is required, you can give the OpenTelemetry destination the full traces address and the API uses it instead. Enter it in the optional **Traces endpoint URL** field, under **Advanced** in the **Traces** section.